A request to Claude for an interactive PDF form, a PDF with fields that recipients fill in digitally, starts with a description of the task. The user tells Claude four things: what kind of form is needed, what information it should gather, who will fill it out, and which specific fields or sections it should include. A conference organizer, for example, would ask for an attendee registration form and list its sections.